The marketing assistant at a small dental supply company has some posts already queued in HubSpot and others still being written. She asks which list to trust when she wants to know what is actually going out.

The social-content-engine skill in Anthropic's Small Business plugin splits the job by status. If HubSpot is connected, its staged queue is the system of record, meaning the authoritative list, for anything already scheduled. The skill's content calendar, kept as `content-calendar.md` in the working folder, covers everything still in draft. So for next week's scheduled post she checks the HubSpot queue, and for the unfinished ideas she looks at the calendar. This division applies on the condition that HubSpot is connected.